Launch Phenomenon is the 5–10 minute opening phase of a grades 9–12 science lesson in Anthropic's `k12-lesson-plan-creation` skill. It presents a complex observable phenomenon that is socially or scientifically relevant. Students write an initial mechanistic explanation, meaning one that says how and why it happens, and they do so independently; the skill notes that "silence is productive." The teacher posts the unit driving question and links the lesson to the unit's developing explanatory model by asking what piece of the big puzzle the lesson investigates.